**My Prospector query in Common Room came back with nothing but IDs and company names. Where are the size and funding details?**

Those fields have to be requested, because `ProspectorCompany` queries default to only `id` and `name`. The prospect skill in the Common Room plugin therefore has Claude ask for these fields in the query itself, so that no second call is needed:

`primaryWebsite`, `employees`, `revenueRange`, `subIndustry`, `technologies`, `raised`, `location`

Recent news is a separate matter, since Prospector doesn't cover it. The skill tells Claude to run a quick web search on the top 3–5 companies for funding, product launches and leadership changes, and to include the findings as brief annotations next to each company.